The IAM roles that you create for EFS customer-owned storage on Amazon S3 (Enterprise Frontier Safeguards, in beta) are Anthropic's path into your bucket. Anthropic assumes them from its AWS account, `804820989669`, and acts in Amazon S3 and AWS KMS as those roles. A role's trust policy is not always enough: if your AWS organization has a resource control policy (RCP) denying AWS STS actions to principals outside the organization, AWS rejects the assume-role requests regardless of the trust policies.